Switching a development callback on `127.0.0.1` to another path looks harmless to the maintainer of an SQL-tutoring tool. The tool is a live Linked billing app, a beta Claude Platform OAuth feature, and its organization doesn't have invoiced billing, which would exempt changes from domain checks and review.

The edit has consequences. The Claude Console never checks local redirect URIs for domain proof, but changing one still sends the app to Anthropic's review. Domain proof on a live app is requested only after an edit to the homepage or a redirect URI; a new name or logo doesn't prompt it. When the check runs, it covers all of the app's domains, including untouched ones, and names each that no proven domain of the organization covers. The maintainer proves those one at a time, then clicks **Save and send**.